# Design Note: Generating Very Long Reports with Claude Sonnet 5

**Requirement.** A reporting service reads large collections of text and chart images and writes reports that may reach 200k tokens. No user waits on the result.

**Input side.** Claude Sonnet 5 takes both text and images and produces text, which matches the job. Its context window is 1M tokens. For capacity planning we use the figures for the current tokenizer, introduced with Claude Opus 4.7: 1M tokens is approximately 555k words or 2.5M Unicode characters. The older rule of about 750k words per 1M tokens applies to models that predate that tokenizer.

**Output side.** The synchronous Messages API caps Claude Sonnet 5 at 128K output tokens, short of the requirement. The Message Batches API raises the cap to 300k tokens when the `output-300k-2026-03-24` beta header is sent. We therefore use batches and accept a dependency on a beta feature.

**Cost.** Batch requests cost half the base price on input and output. From base rates of $2 and $10 per million tokens, a 200k-token report costs $1 in output through batches.

**Portability.** The 300k beta is also supported on Claude Opus 5.5, Claude Opus 5, Claude Sonnet 5.5, Claude Haiku 5.5, Claude Opus 4.8, Claude Opus 4.7, Claude Opus 4.6 and Claude Sonnet 4.6. Claude Sonnet 5.6, the current Sonnet model and the recommended migration target for the legacy Claude Sonnet 5, does not appear in that list, so long-output support needs checking before a move.